**Keeping the runner's user out of SSH**

When the Linux VM of a Claude Code self-hosted runner has an SSH server, the runner's own account should be denied access to it. In the example setup for Debian or Ubuntu on x86-64, where runners point at the public beta self-hosted Agent Proxy, that account is `claude`. One line in `/etc/ssh/sshd_config.d/claude-runner.conf` does the job, using the `DenyUsers` directive:

```bash
echo 'DenyUsers claude' | sudo tee /etc/ssh/sshd_config.d/claude-runner.conf
```